A diagnosis claim may only carry codes that are valid and billable, so picking a code from search results is not the end of the work. Each selected ICD-10-CM code still has to be confirmed before it goes on the claim. For that confirmation, Claude is directed to call either `lookup_code` or `validate_code` on the ICD-10 Codes connector. The instruction comes from the lookup step of the icd10-cm-skill in the anthropics/healthcare GitHub repository.